**I'm putting a model picker in front of a web agent that calls Claude through Amazon Bedrock (bedrock-runtime). What options can go in the dropdown if every one has to drive a browser?**

Offer these thirteen, all of which can use the browser use tool through the Messages API on Amazon Bedrock (bedrock-runtime):

- Claude Fable 5.2, Claude Fable 5.1, Claude Fable 5
- Claude Mythos 5.2, Claude Mythos 5.1
- Claude Opus 5.6, Claude Opus 5.5, Claude Opus 5, Claude Opus 4.8
- Claude Sonnet 5.6, Claude Sonnet 5.5, Claude Sonnet 5
- Claude Haiku 5.5

The tool lets Claude navigate, read, and interact with webpages in a browser that your application runs. The separate Amazon Bedrock platform has a different model list, so this dropdown fits bedrock-runtime specifically.